Which models take a thinking token budget on the Claude API without being marked deprecated for it? Three do, through the Messages API: Claude Haiku 4.5, Claude Opus 4.5 and Claude Mythos Preview, each listed as available. Two others, Claude Opus 4.6 and Claude Sonnet 4.6, are listed as deprecated, and Claude 4.7 and later models answer with a 400 error. The setting is extended thinking, enabled by passing `{"type": "enabled"}` with `budget_tokens` in `thinking`. It is a legacy feature, needed only for thinking from a model that lacks adaptive thinking.